A backend developer at a logistics firm has inherited a large service written in Go. She works with Claude Code every day and wants language-aware help when she restructures packages and studies unfamiliar code. She wonders whether Anthropic publishes anything for this.

The plugin that fits her need is gopls-lsp. It lives in Anthropic's claude-plugins-official repository, under `plugins/gopls-lsp`, and the `/plugins` folder holds internal plugins developed and maintained by Anthropic. Its README describes it as a "Go language server for Claude Code, providing code intelligence, refactoring, and analysis." Those three capabilities match her work of understanding and reshaping the service.

To use it, she needs gopls, the Go language server, on her machine. The README gives this command:

```bash
go install golang.org/x/tools/gopls@latest
```

She then confirms that `$GOPATH/bin` (or `$HOME/go/bin`) is in her PATH.